**Q: Slack is listed in my `.mcp.json`, so the product-legal setup should show it with a checkmark, shouldn't it?**

Not on that basis alone. The cold-start-interview skill in the product-legal plugin (Anthropic's anthropics/claude-for-legal repository) treats a connector listed in `.mcp.json` as *available* and one that actually responds as *connected*. It tells Claude to report ✓ only after a successful test call, such as a simple MCP list or search, and never from configuration alone. An untestable connector gets ⚪ plus a one-line how-to, and a missing one gets ✗ with the manual fallback and connection steps. The report form is:

```
- ✓ [Integration] — connected (tested)
- ⚪ [Integration] — configured but not verified. Open your MCP settings to confirm.
- ✗ [Integration] — not found. [Feature] will fall back to [manual alternative]. [How to connect.]
```